**Model intelligence as a latency lever**

Increasing model intelligence is one of the ways Anthropic's commerce agents guide (September 2, 2026) proposes to reduce the turns a task takes. The argument is that a smarter model plans and issues its tool calls more efficiently, which often outweighs its slower tokens. If queries skew complex, or production shows more than about five turns per task, the smarter model is frequently the faster one. Which model that is depends on traffic, so it should be chosen by a sweep over the eval suite.